A woman who was turned down for a trial last month, for a reason that has since changed, calls the clinic to try again. The enrollment assistant isn't sure whether a second attempt can be permitted or whether she would need a fresh ID. The example text in Section 5.4 Screen Failures of the NIH-FDA Phase 2/3 clinical trial protocol template, found in the clinical-trial-protocol skill of Anthropic's anthropics/healthcare repository, addresses both points. Individuals who did not meet the criteria for participation because of a modifiable factor, which the protocol writer specifies, may be rescreened. Rescreened participants should be assigned the same participant number as for the initial screening. Since this wording is customizable, the assistant checks which modifiable factor the trial's own protocol names.